A serious vulnerability sat unread for four days because nobody on Amara's e-commerce team remembered to open the security dashboard. The team lives in Slack and plans its work in Jira. Claude Security, the beta scanner in Claude.ai for Claude Enterprise accounts, can bring the alert to them through webhooks, which push an event to other systems in real time whenever a new finding is reported. Amara creates webhooks in Claude Security settings and wires them into Slack or Jira. Her team then learns about new findings in the tools that it already watches, and triage can start without anyone having to check the Claude Security dashboard.